After a successful trial with a handful of testers, an auction-listing generator for antique dealers is ready for every dealer who wants to pay for their own Claude usage. It runs on Linked billing, in beta on the Claude API, where customers link their organizations to an app and Anthropic charges them for requests billed to them.

A new app starts in testing, open only to the test users you name. To reach customers, you prove your domain and publish the app, and Anthropic then reviews it. If Anthropic invoices your organization for its API usage, the app skips that review. Whoever does this work needs the Admin role in the organization, and the app must already be set up for Linked billing.